During the last outage, one backend engineer worked with an AI assistant in a private window and pasted fragments into Slack. The database specialist who had a better theory could not steer the investigation, and afterwards nobody could reconstruct the reasoning.

Claude Tag, in public beta and currently available in Slack, addresses this by making Claude a member of the incident channel under its own identity. The conversation and the institutional knowledge stay in the channel, and anyone there can guide and action the response.

For this team, the database specialist could test her hypothesis in the shared thread while a colleague explores another option, with everyone investigating in real time. The channel history adds to the auditability of the response. The AI-native SDLC playbook places this way of working in Stage 6 (Maintain), alongside metric-triggered monitoring.